**My MCP client sends its version and capabilities once when it connects. Why do later calls fail with `-32602`?**

One cause of that error is missing per-request metadata. Under the Model Context Protocol (MCP) specification 2026-07-28, every client request MUST include two `_meta` fields: `io.modelcontextprotocol/protocolVersion` (a string) and `io.modelcontextprotocol/clientCapabilities` (type `ClientCapabilities`). Servers use them to identify the version and capabilities in use without relying on prior connection state.

A request missing either field is malformed. The server MUST reject it with JSON-RPC error `-32602` (Invalid params), and on HTTP the status MUST be `400 Bad Request`. This request carries both fields:

```json
{
  "jsonrpc": "2.0",
  "id": 2,
  "method": "tools/call",
  "params": {
    "name": "get_weather",
    "arguments": { "location": "New York" },
    "_meta": {
      "io.modelcontextprotocol/protocolVersion": "2026-07-28",
      "io.modelcontextprotocol/clientCapabilities": {}
    }
  }
}
```